Before users of Claude Desktop on third-party (3P) can sign in with the `external-idp` credential kind, the desktop app needs a registration at the organization's identity provider, set up as a public client with PKCE. That registration has an OAuth client ID, and the app's configuration must contain it. The ID is entered as a string in `clientId`, an attribute that the `inferenceIdpOidc` object (since version 2.7032.0) marks as required.